**Q: What's inside each of Claude's building blocks, and which ones can include code?**

Three of the five can include code, according to the comparison table in Anthropic's guide "Skills explained" (March 5, 2026): Skills, subagents and MCP (the Model Context Protocol, an open standard for connecting to external systems). Prompts and Projects cannot. As for contents, the table says that Skills contain instructions, code and assets. Prompts contain natural language. Projects, which are workspaces with their own knowledge bases, contain documents and context. Subagents, the specialized assistants to which Claude delegates tasks, contain full agent logic, and MCP contains tool definitions.